The assistant that tracks stock for a wholesale distributor has grown one instruction at a time, and its prompt now runs for pages. The developer who inherited it wants to split it into smaller parts but worries about breaking behavior along the way.

She can practice on a similar case in the Code with Claude workshop "Compose Multi-Agent Systems with Skills and MCP", kept in the `agent-decomposition/` folder of Anthropic's anthropics/cwc-workshops repository. Its starting point is an inventory agent with a 400-line prompt. The workshop decomposes that agent on Claude Managed Agents into three kinds of pieces: skills, code execution and `callable_agents`.

Her worry about breakage is handled by evals, the tests that score the agent's behavior. The workshop uses them to verify each step of the decomposition, so every change gets checked as it is made.